**Deletion time under Claude Enterprise custom data retention**

Custom data retention on a Claude Enterprise plan carries out deletion at midnight UTC on the scheduled day. The scheduled day follows from the last activity and the retention period that the organization has set. For example, a conversation whose last message is at 3PM UTC on March 1, under a 30-day retention period, is deleted at midnight UTC on March 31. That deletion is permanent.